Budget-based thinking, set with `ThinkingConfigParamOfEnabled(budgetTokens)` in the Anthropic Go SDK, gives Claude's internal reasoning a token budget. Its status on the Claude API has three stages by model:

- Older models: it is the method to use.
- Opus 4.6 and Sonnet 4.6: it is deprecated.
- Fable / Mythos 5/5.1/5.2, Opus 4.7+ and Sonnet 5+: it is removed, and sending it returns a 400.

The models in the second and third groups use adaptive thinking.